An organization that wants its Claude Managed Agents (beta) sessions to stop using tools from Model Context Protocol (MCP) servers has a switch for that in the Claude Console. The person who can change it is an organization admin, and Amazon Bedrock does not offer this Console setting. The feature that the switch disables is called the MCP connector.